At the close of a guided build on Claude Managed Agents, a founder sees the overview page opened again, along with a table recapping the primitives, the log of runs and 1–2 tailored extensions, and a hygiene sweep is carried out. Anthropic's launch-your-agent skill hands this closing work over: its last action is to invoke `/wrap-up`, which is responsible for all of it.